Staying at low effort and moving downward through the tiers was sufficient to locate the winning Claude configuration for one measured everyday workload. The starting tier cleared the eval, and the tier beneath it cleared it as well, provided leftover prompt cruft had been removed; that second configuration won. A further test of the tier below the winner follows in the procedure, though the real program never ran it. The sequence is the ordinary-workload replay of the model × effort cost walk.